**Do we need the eligibility mark if we hold our own key and bucket?**

*Planning an EFS rollout on Claude Platform. My checklist has "run eligibility check" and "set eligibility mark". We answer No on the end-user question and the key and bucket are ours. Keep those two items?*

Drop both. With Enterprise Frontier Safeguards (EFS), answering No to the question about your end users while holding the key and bucket puts you on the whole-application path, where a single user profile covers the application. That path skips the eligibility check and the eligibility mark. Approval is a separate matter and stays on the checklist: the user profile still has to be approved for your whole application, and it can be used only with that key and bucket.